A discussion-forum product has a tool that saves comment threads, where each comment can hold replies that are themselves comments. It worked for months. After the developer allowed Claude's scripts to call it, requests began failing with `400 invalid_request_error` and a message containing `Circular $ref detected`.

The change enabled programmatic tool calling on the Claude API, in which Claude's code calls tools from a code execution container (version `code_execution_20260120` or later). A custom tool is ineligible for it when its `input_schema` has a recursive `$ref`, meaning a reference cycle such as a schema pointing back to itself. The comment schema has exactly that shape.

The failure comes from pairing such a schema with a code execution version in `allowed_callers`, the field listing who may call the tool. Direct tool calling accepts the identical schema, which explains why it worked earlier.